**How to Open a New Matter with `/regulatory-legal:matter-workspace new`**

These steps apply to the regulatory-legal plugin in Anthropic's claude-for-legal repository, with matter workspaces enabled. A matter workspace is a folder that holds one engagement's context. The skill's argument pattern is `<new | list | switch | close | none> [slug]`, and it dispatches on the first token of `$ARGUMENTS`, so `new` comes first.

1. **Choose a slug.** A slug is the matter's short name, in lowercase with hyphens.

```
/regulatory-legal:matter-workspace new zenith-renewal
```

The skill tells Claude to confirm that the slug is not already in `matters/` or `matters/_archived/`, and to ask for a different one if it is.

2. **Answer the intake interview.** It collects the client (or the internal business unit, if in-house), the counterparty (there may be several), the matter type, the confidentiality level, key facts in 2–5 sentences, matter-specific overrides to the practice playbook, and the slugs of related matters.

3. **Pick from the listed categories.** Matter types are rulemaking, comment period, gap remediation, agency inquiry, enforcement response, standing topic and other. Confidentiality is standard, heightened or clean-team; heightened prompts extra care in cross-matter settings.

4. **Review the files.** The skill writes `matter.md` from a template, starts `history.md` with a single "Opened" entry, and creates `notes.md` empty.

5. **Decide whether to switch.** Creating a matter does not make it active. Claude is instructed not to switch automatically but to ask you, offering `/regulatory-legal:matter-workspace switch <slug>`.